**Worked Example: Checking Figures from a 10-K with CiteLLM**

An analyst wants several figures from a 10-K in PDF form and uses CiteLLM, a connector for Claude that attaches citations to answers from documents. The steps below follow CiteLLM's own description of how the product works.

1. **Sign in.** The analyst signs in with Google. CiteLLM states that the user's PDFs are private and temporary by default, and that they are never used for training.

2. **Ask about the document.** The analyst asks Claude for the figures. CiteLLM says that every answer arrives with a precise citation, which is the page and passage that it came from, highlighted in an interactive viewer. The same applies when the question concerns a contract clause or a report's key points.

3. **Follow a citation.** A click on any answer takes the analyst to its origin in the PDF. By CiteLLM's account, verification then takes seconds and replaces a search through the document.

4. **Inspect a calculation.** Suppose that one requested number has to be computed from others. CiteLLM displays the formula for that calculated figure and highlights each input.

5. **Approve or flag.** The analyst goes through the answers and marks each one as approved or flagged. A review can hold up to 20 PDFs and 100 answers at once, so the analyst could work with several documents together within those limits.

6. **Export.** To keep an audit trail of the work, the analyst exports a highlighted PDF or an evidence report.